**Q: First time contributing to a repo that uses Claude Approvals. What are the steps to get my pull request merged?**

Start with the title of the **Claude Approvals** check, the text beside its name in GitHub's list of checks. It says where the pull request stands, such as who still has to approve. Next, do what that status calls for. That might mean asking someone with write access to approve, fixing the findings that Code Review posted, or waiting for a review to finish.

Then read the title again, because it can change when someone approves or you push, and a push that changes the diff can make earlier approvals stop counting. Once the check passes, merge as your repository's GitHub rules allow. Claude can also post an approving review, but only where the repository's policy allows it.